**`.mcp.json` in Claude for Legal plugins**

`.mcp.json` is the file in a Claude for Legal plugin where connectors are swapped. A team points it at its own CLM (contract lifecycle management system), DMS (document management system), e-discovery platform, launch tracker or HRIS (human resources information system). A connector lets Claude read from and, where scoped, write to that data. The README of Anthropic's claude-for-legal repository says skills fall back gracefully when a connector isn't configured, with "no silent no-ops."